For an all-hands slide, a chief of staff needs the five connected tools that the most employees used in Claude, and also the five least used.

The Claude API's beta Get Connector Usage endpoint can rank them directly. When `order_by` names a metric, `order` defaults to `desc`, which gives a top-N ranking. Setting `order=asc` reverses it:

```
GET /v1/organizations/analytics/connectors?date=2026-06-08&order_by=distinct_user_count&limit=5
GET /v1/organizations/analytics/connectors?date=2026-06-08&order_by=distinct_user_count&order=asc&limit=5
```

`order` takes `asc` or `desc` and applies to `order_by`. When `order_by` is omitted, it applies to the default sort field, `connector_name`, where the default direction is `asc`. Sending `order` alone returns 400 if the request has `group_by[]` or a filter on `product`, `rbac_group_id` or `user_id`. The endpoint requires a Claude Enterprise plan and an API key with the `read:analytics` scope.